A property-management tool polls its Claude Managed Agents sessions on a timer to learn when an agent is waiting for a landlord's approval. The developer would rather be told when something changes.

Managed Agents webhooks fit: Anthropic POSTs to an HTTPS endpoint, registered in the Console, when a resource changes state. The payload holds only the event type and resource IDs, so after signature verification the handler takes three steps. It switches on `data.type`, fetches the resource by its named ID (such as `data.session_id`) to get current state, and returns a 2xx response to acknowledge the delivery.

With the Python SDK and Flask, where `notify_user` is the tool's own function:

```python
@app.route("/webhook", methods=["POST"])
def webhook():
    try:
        event = client.beta.webhooks.unwrap(
            request.get_data(as_text=True),
            headers=dict(request.headers),
        )
    except Exception:
        return "invalid signature", 400

    data = event.data
    match data.type:
        case "session.status_idled":
            session = client.beta.sessions.retrieve(data.session_id)
            notify_user(session)

    return "", 204
```